**Intermediate files by audience in the S&P Global tear-sheet skill: a comparison**

The tear-sheet skill in the S&P Global plugin (repository anthropics/financial-services) keeps retrieved data in intermediate files under `/tmp/tear-sheet/`. The table compares their use across four audiences: ER (Equity Research), IB (IB/M&A, investment banking), CD (Corp Dev, corporate development) and Sales (Sales/BD).

| File | Columns or structure | ER | IB | CD | Sales |
|---|---|---|---|---|---|
| `company-profile.txt` | Key-value text | Yes | Yes | Yes | Yes |
| `financials.csv` | `period,line_item,value,source` | Yes | Yes | Yes | Yes |
| `calculations.csv` | `metric,value,formula,components` | Yes | Yes | Yes | Yes |
| `segments.csv` | `period,segment_name,revenue,source` | Yes | Yes | Yes | No |
| `valuation.csv` | `metric,trailing,forward,source` | Yes | Yes | Yes | No |
| `peer-comps.csv` | `ticker,metric,value,source` | Yes | Yes | Yes | No |
| `consensus.csv` | `metric,fy_year,value,source` | Yes | No | No | No |
| `ma-activity.csv` | `date,target,deal_value,type,rationale,source` | No | Yes | Yes | No |
| `earnings.txt` | Quarter, date, key quotes, guidance, key drivers | Yes | Yes | No | Yes |
| `relationships.txt` | Customers, suppliers, partners, competitors, each with descriptors | No | Yes | Yes | Yes |

Three files are common to every audience. The profile file carries fields such as name, ticker, exchange, HQ, sector, market_cap, enterprise_value, stock_price, 52wk_high, 52wk_low, shares_outstanding, beta and ownership. The calculations file is written in Step 3b, the skill's calculation pass.

Segment, valuation and peer data serve all audiences except Sales/BD. Consensus data is exclusive to Equity Research, and M&A activity is limited to IB/M&A and Corp Dev. The two structured text files each omit one audience: Corp Dev does not use `earnings.txt`, and Equity Research does not use `relationships.txt`.